**FAQ: Does MCP SEP-3398 Affect My Client, Server or SDK?**

SEP-3398 (Release Cycle Updates) is a Process proposal for the Model Context Protocol (MCP), accepted on 2026-10-14.

**Must deployed clients or servers change?**
No. The proposal alters how contributions and releases are handled. It adds no protocol messages, no schema changes, no version-negotiation changes and no new requirements for deployed clients and servers.

**Are current specification versions still usable?**
Yes. Existing date-based specification versions remain valid.

**Does it change authentication or how user data is handled?**
It introduces no new authentication behavior, no new handling of user data and no new protocol attack surface.

**Can a critical vulnerability be fixed while a release is frozen?**
Yes, through the emergency process. That process requires a full Core Maintainer vote, implementation review and relevant validation, and it preserves coordinated disclosure. Public queue entries and release notes must not reveal embargoed vulnerability details prematurely.

**Do the SDK beta and stable milestones change SDK tiers?**
They make release expectations explicit, and the procedures for assigning tiers stay as they were. Experimental features and extensions remain outside mandatory tier coverage.

**Does it replace SEP-1850?**
Only in part. It updates the sponsorship and scheduling portions of SEP-1850. Canonical upstream PRs, PR-based numbering, sponsor-managed statuses and the existing finalization requirements are all retained.

**Will older Final SEPs be edited to match?**
No. Final SEPs stay as historical records. Adopting the process updates the current contributor guidance and leaves those records as written.